**The `auto` permission policy for custom tools**

The `auto` permission policy, in beta for custom tools in Claude Managed Agents as of December 9, 2026, has the server check every call to a tool. A custom tool is one that the developer's app runs itself. Each check ends in one of three ways. A call that the server judges safe is allowed, a call that it judges high-risk is denied, and a call that it can't classify either way is sent to the developer as a question.